# Pull request description: add CI federation for `docs-agents`

**Summary.** Using the Anthropic Terraform provider, this change gives our existing `ci` service account resource a role in the `docs` workspace and adds a federation rule. A matching GitHub Actions run trades its OIDC token for a short-lived Claude API access token that acts as the account in that workspace.

```hcl
resource "anthropic_workspace_service_account" "ci" {
  workspace_id       = anthropic_workspace.docs.id
  service_account_id = anthropic_service_account.ci.id
  workspace_role     = "workspace_developer"
}

resource "anthropic_federation_rule" "deploy" {
  name      = "docs-deploy"
  issuer_id = anthropic_federation_issuer.github.id
  match = {
    claims = {
      repository_id       = var.github_repository_id
      repository_owner_id = var.github_repository_owner_id
      ref                 = "refs/heads/main"
      event_name          = "push"
    }
  }
  oauth_scope = "workspace:developer"
  target = {
    service_account = { service_account_id = anthropic_service_account.ci.id }
  }
  workspace_id = anthropic_workspace.docs.id
}

output "federation_rule_id" {
  value = anthropic_federation_rule.deploy.id
}
```

**Notes for reviewers**

- `workspace_developer` and `workspace:developer` are both correct. The first is the membership's role, and the second is the rule's scope.
- The four claims admit only runs that a push to this repository's main branch started. The subject isn't matched, because GitHub Actions has more than one format for it.
- `target` names the account that the token acts as, and `issuer_id` refers to our GitHub Actions issuer resource.
- The workflow authenticates with the rule whose ID `federation_rule_id` exposes.

**Before applying.** Both `github_repository_id` and `github_repository_owner_id` must be declared as strings and set to numeric GitHub IDs. To get them, run the command below with our repository's full name in place of `example-org/research-agents`. The repository's ID prints on top, followed by the owner's.

```bash
gh api repos/example-org/research-agents --jq '.id, .owner.id'
```